Permanent deletion of a Smart Report applies to a report that has been archived, and it removes the report's document. Two kinds of people carry it out: organization admins, and the member who ran the report as a delegate with permission limited in scope. In the Compliance API activity feed, the removed report is identified through `report_id`, on an activity whose type is `claude_insights_report_deleted` (the ClaudeInsightsReportDeleted object).